**Q: We've put real effort into tooling around the coding agent we already use. If we adopt Warp, how much choice do we keep?**

Warp allows users to choose their preferred models and coding agents for tasks. Olivia Johnston, Senior Product Marketer at Warp, explained the reasoning in Anthropic's Warp case study: "We want to provide the best place to build with agents, and for a lot of our customers that means giving them the flexibility to choose their favorite coding agent." She said of those customers, "They've invested in tooling and want help building automations, but they want to keep using what they already have." Customers can, for instance, start either Claude Code agents or Warp Agents in the cloud and select the model that best meets their needs.